**Q: If I hand the workshop's τ-bench setup to Claude Code, what is it supposed to ask me before it starts running things?**

Two things, asked together. The τ-bench setup guide in anthropics/cwc-workshops (`rightmodel/TAU_BENCH_SETUP.md`) tells Claude Code to use the `AskUserQuestion` tool once, before executing anything. The first question is the installer: `pip` in a fresh venv, or `uv`, so that it runs the matching commands and prefixes `tau2` with `uv run` if needed. The second is where to clone the repo, with a `tau2-bench/` subfolder of the current directory as the default. The guide tells Claude Code to detect the operating system from the environment rather than ask you. It also says to adapt the install commands to your answers rather than run them verbatim.